**Q: I've got two task tools connected to Claude. How do I make sure the right one answers, and what if I ask for my tasks and no app shows up?**

When more than one of your connectors could handle a request, you have two options: name the service you want in your message, or open the **+** menu in the message box and turn the other connectors off.

If an interactive connector's app, the interface the service displays inside the Claude conversation, doesn't appear, check in the **+** menu that the connector is on. Then ask again, this time naming the service. This applies in claude.ai, the Claude desktop app, and Claude for iOS and Android. The Help Center topic "The interface isn't appearing" has more to try.